**Teams write scopes**

`ChatMessage.Send`, `ChannelMessage.Send`, and `Chat.Create` are the three Teams write scopes of the local Microsoft 365 connector in Claude Desktop. `ChatMessage.Send` lets Claude post messages in Teams chats that already exist. `ChannelMessage.Send` lets it post and reply to messages in Teams channels. `Chat.Create` lets it start 1:1 and group Teams chats. An administrator lists each one in the entry's `scope` field and consents it on the app registration.